**Q: Which files does Claude read first under the Claude Code Migration Kit's code-migration skill, and which rules can't be bent?**

The skill tells Claude to read two files from Anthropic's kit before acting: `[kit path]/README.md`, which defines the process, and `[kit path]/CLAUDE.md`, which defines the standing rules. You set the `[kit path]` placeholder when you install the skill.

Those standing rules override convenience, and the skill names four of them: queues live on disk, sign-off gates end workflows, the rulebook is read-only inside loops, and reviewers are adversarial and separate. The rulebook is the document of migration rules kept at `migration/RULEBOOK.md`.